**Before I build a background refresher for Claude's 5-minute prompt cache, what's the failure mode I should plan for?**

A timed-out refresh. If a keep-alive request (the small call that refreshes the 5-minute entry) doesn't complete, the cache can expire before the next real turn, and that turn has to write to the cache again.

Anthropic hit this in a Claude Sonnet 5.5 triage run with 6-minute pauses before every turn. Just 2 of the session's 39 keep-alive requests timed out, and the cache lapsed ahead of those two turns. Cache writes for the session reached 214,000 tokens, where the other two runs wrote 80,000 to 85,000, and the session cost 38% more than the 1-hour-cache session from the same run.